**How To: Go from Scattered Materials to On-Brand Content with Brand Voice**

The Brand Voice plugin in the Claude marketplace offers three commands that cover finding brand materials, turning them into guidelines and applying those guidelines.

```
/discover-brand
/generate-guidelines
/enforce-voice
```

**1. Find the materials.** Run `/discover-brand` to search connected platforms for brand materials. The result is a discovery report. The plugin also has a discover-brand skill, which orchestrates autonomous discovery across these enterprise platforms: Notion, Confluence, Google Drive, Box, SharePoint, Figma, Gong, Granola and Slack.

**2. Build the guidelines.** Run `/generate-guidelines`. It accepts documents, transcripts, discovery reports or any combination, so the report from step 1 is one possible input among several. The guideline-generation skill covers the same kind of work, building brand voice guidelines from source materials. It is meant for requests worded like "generate brand guidelines", "create a style guide" or "extract brand voice".

**3. Write with the guidelines.** Run `/enforce-voice` to apply brand guidelines to content creation. The brand-voice-enforcement skill also applies guidelines to new content, and it is intended for requests such as "write an email", "draft a proposal", "create a pitch deck" or "write a LinkedIn post".

The plugin's marketplace listing sums up the aim this way: after searching Notion, Google Drive, Confluence, Gong, Slack and meeting transcripts, Brand Voice distills the strongest brand signals into a single source of truth and applies them to every piece of AI-generated content.